**Q: I assumed a company newsletter should read like neutral third-person reporting, as in "the company launched a product." Is that what Anthropic's internal-comms skill asks for?**

No. The company newsletter guide in the internal-comms skill (anthropics/skills repository) tells Claude to use the "we" voice, on the grounds that the writer is part of the company. It says many of the bullets should say "we did this" or "we did that." The guide also asks for bullets that are short and to the point, each probably no longer than about 1-2 sentences. So a line that might read "the company launched a product" in third-person reporting would become a brief bullet such as "we launched a product."